Marco, a Microsoft administrator at a manufacturing company, gets a ticket saying Claude hit a permission error. He opens the Entra admin center, scans the app's list of permissions for something marked as missing, and finds nothing wrong.

He is looking in a place that can't show it. For the Microsoft 365 connector, the **Permissions** page of the **M365 MCP Server for Claude** app shows only the permissions the tenant has already approved, so a missing one doesn't appear there.

To find what's missing, an Owner on a Team or Enterprise plan can run **Test permissions** in Claude under **Organization settings > Connectors**. If Marco is a Global Administrator, he can also select **Grant admin consent** on that same **Permissions** page, which approves every permission the connector requests.